**Following an agreement through Spellbook's autonomous contract management**

Autonomous contract management is a capability from Spellbook, the legal AI company whose Claude-powered agents draft and review contracts. Anthropic's case study described it as recently launched. It moves an agreement through an organization across the whole life of the document, in this order:

1. **Request.** The process starts at the moment a salesperson asks for an agreement.
2. **Triage.** This is the first stage that follows the request.
3. **Review.** Review comes after triage.
4. **Negotiation.** The agreement then passes through negotiation.
5. **Storage and long-term monitoring.** The path ends with the agreement stored and monitored over the long term.

Review is only one stage of this path, and that reflects the company's stated direction. Looking ahead, the Spellbook team wants Claude to go from reviewing agreements to actually running them. The case study presents that as an aim for the future.

In-house legal teams see thousands of contracts flow through them each year, and the case study reports that these teams were adopting Spellbook fastest. Its reason is that every contract they automate speeds up the businesses they support. In the words of CEO and co-founder Scott Stevenson, "They were just waiting for something that actually worked."

Spellbook builds on models that it does not own. According to the case study, each new model had raised the ceiling, and the company is built to capture whatever arrives next. Stevenson credited that approach for what he called "an incredibly differentiated product," made "by building on top of foundation models and capturing the gains of their continued improvement."